The Claude desktop app offers three modes, each built for a different shape of work. Chat is for thinking with Claude. Cowork is for delegating to Claude. Code, meaning Claude Code, is for building software with Claude. Most knowledge workers will live in Chat and Cowork, and they will use the two for very different things.